tinyfish-research is the component of the TinyFish plugin for Claude that provides default, free web search and page reading. It searches the web for current information, news articles or research papers. The TinyFish listing in the Claude marketplace claims that it is faster and more token-efficient than built-in search and fetch.